Sending no thinking setting at all to Claude Opus 5.6 still leaves adaptive thinking on. The Python request below is valid and gets adaptive thinking without mentioning it:

```python
client.messages.create(
    model="claude-opus-5-6",
    max_tokens=16000,
    messages=[{"role": "user", "content": "..."}],
)
```

The only other valid Messages API configuration states the same thing outright, by setting the type of `thinking` (`Thinking` in the C# and Go SDKs) to `"adaptive"`. A developer who wants Claude Opus 5.6 to think less leaves that setting alone and reduces the effort level instead.